**Q: Once my connector is published in Claude's directory, can I see how it's doing? I'd love to know whether people use it and where it breaks.**

You can, through the feature that Anthropic calls observability for developers building connectors. It gives connectors published in Claude's connectors directory a dashboard showing how they perform across Claude product surfaces. With it, developers can track adoption, diagnose errors and latency, and break down usage by product. Anthropic describes the dashboard as being for published connectors in the directory. It listed the feature on July 28, 2026 among those shipped that year to make the Model Context Protocol (MCP) easier to build on and deploy.